**Q: In my cost experiments on the Claude API I'm treating caching as one more variable to tune, next to model and effort. Reasonable?**

It's better handled as configuration. In a Claude cost-reduction search, prompt caching isn't a lever you search over. It is a setup that has to be working, because the accuracy of every cost measurement depends on its health. A comparison between two models or effort settings means little if the cache was working in one run and broken in the other.

Watch for the way it usually fails: silent invalidation, where the cache stops being read and nothing announces it. For that reason you check it deliberately at the start, for example by confirming that `cache_read_input_tokens` is nonzero in responses, and check again after changing a lever.